User profiles are a Claude Platform feature, launched October 20, 2026, for telling Anthropic which of your end customers each API request is for. They suit organizations that operate a platform or gateway, or that resell API access: a safety enforcement action can then apply to one end customer instead of the whole organization. The feature uses the `/v1/user_profiles` endpoints, which the SDK and the `ant` CLI support.